Antibody humanisation, clinical protocol review and literature mining are examples of work that needs its own declared use case. An organisation that also designs protein binders should not write these activities into its binder statement as a way to "cover" them. The instruction to declare them separately appears among the notes on adapting the use case template in Binder Gauntlet, the de novo miniprotein binder guide in Anthropic's GitHub repository anthropics/life-sciences.